At a city government office, Ingrid created an AD FS relying-party trust for the Claude gateway and gave it the identifier `claude-gateway`. She entered that same text as the token audience in the desktop settings, and AD FS finds no match.

The field is `resource` in the `inferenceGatewayOidc` object of Claude Desktop on 3P. For AD FS it must be one of the relying-party trust's identifiers. A value with no scheme is sent as `https://<value>`, so her entry went out as `https://claude-gateway`. A plain name or GUID cannot match for this reason.

Ingrid adds an `https://…` or `urn:…` identifier to the trust, such as `urn:example:claude-gateway`, and enters exactly that in `resource`. The attribute is used only with `bearerTokenType` set to `access_token`, and users must sign in again after it changes.